`.customToolUseId(...)` is a builder method on `BetaManagedAgentsUserCustomToolResultEventParams`, the beta class in the Anthropic Java SDK for returning a custom tool result to a Claude Managed Agents session. The value it takes is an event ID: the `id` of the `agent.custom_tool_use` event that the result answers, such as `sevt_abc123`. A result is built only after the event's `evaluated_permission` is checked, since an `ask` needs confirming before the tool runs and a `deny` gets no answer.

```java
BetaManagedAgentsUserCustomToolResultEventParams.builder()
    .customToolUseId("sevt_abc123") // the agent.custom_tool_use event's id
    .addTextContent("All 42 tests passed.")
    .build();
```